**Improving an agent without writing an agentic loop**

An agent can go from guessing to searching data sources, delegating fact-checks and remembering preferences without its developer writing an agentic loop. With the Claude Agent SDK for Python, each of those abilities comes from a separate primitive stacked on the previous ones: tools for lookups, sub-agents for delegation, and hooks paired with a persistence tool for memory. The Agent SDK workshop shows this progression on a single company-briefing task in its guided demo, which is re-run from the repo root after each primitive is enabled:

```bash
./workshop demo
```